**Removed an authorization server, but the address slot is still taken**

*I deleted our authorization server, yet its address still shows in the Gateways table and counts toward our limit. Bug? Also, can one address be both a gateway and an auth server?*

It's expected. In Claude Tag federated agent access, an authorization server's audience address stays listed in the **Gateways** table after you remove the server. It keeps its place among the 5 registered addresses until you remove it from that table too.

On your second question, no: a registered address can be connected as a gateway or as an authorization server, but not as both. If you need both kinds of connection, use two different addresses.